**Stytch MCP Server: which tools handle redirects?**

Four tools cover Redirect URLs, one each for creating, reading, updating and deleting:

- `createRedirectURL` adds a Redirect URL.
- `getAllRedirectURLs` retrieves all of them.
- `updateRedirectURL` changes one.
- `deleteRedirectURL` removes one.

The Stytch MCP Server comes from the Stytch plugin in the Claude marketplace and lets AI assistants manage a Stytch Project programmatically. Note the spelling of these names: "URL" is in capitals throughout, and only the read tool is plural, since it fetches the whole set. The tool list has no separate tool named for getting a single Redirect URL.